**Worked example: setting up Claude Code for several terminal tabs**

Priya runs Claude Code in several tabs and names her sessions with `/rename` so that she can return to them. She has three goals: tabs that keep the titles Claude Code generates from each conversation, a view of the model and context usage under the prompt, and her own color theme. Her `~/.claude/settings.json` becomes:

```json
{
  "terminalTitleFromRename": false,
  "statusLine": {
    "type": "command",
    "command": "jq -r '\"[\\(.model.display_name)] \\(.context_window.used_percentage // 0)% context\"'",
    "padding": 2
  },
  "theme": "custom:harbor"
}
```

**Tab titles.** `terminalTitleFromRename` is a Boolean that defaults to `true`, so a name given with `/rename` or `--name` would normally replace the generated title on the tab. Priya's `false` leaves the generated title in place. Her names still apply: a session called `billing-fix` shows up in the session picker and is found by `/resume billing-fix`. Had she wanted Claude Code to leave the terminal title untouched, this key would be the wrong choice, and she would set `CLAUDE_CODE_DISABLE_TERMINAL_TITLE` to `1`.

**Status line.** The `statusLine` key renders a line below the prompt from her command, which prints the model name and the context usage. The `padding` value of `2` adds two characters of horizontal spacing. The command runs in a shell, and she must have `jq` installed.

**Theme.** Custom themes come from `~/.claude/themes/` or from a plugin, and `theme` selects one with `"custom:<slug>"` or `"custom:<plugin-name>:<slug>"`. Priya's theme has the slug `harbor`, so she writes `"custom:harbor"`.